At a civil engineering consultancy on Claude Enterprise, a developer is designing a table with one row per employee per day. Managers want to see whether each person mainly talks to Claude, builds software with it, or both, and the developer needs to know which columns are realistic.

User activity data from the Claude Enterprise Analytics API matches that shape, since it gives per-user daily metrics in several groups:

- **Chat:** conversations, messages, projects, files, and artifacts
- **Claude Code:** sessions, commits, pull requests, lines of code, and tool actions
- **Chat and Cowork unified:** chat activity and Cowork sessions
- **Other Claude products**

One API therefore covers both the report writers and the programmers. User activity counts as engagement data, which is available on all Enterprise plans. Calls need an Analytics API key with the `read:analytics` scope, created in claude.ai by the primary owner.